A developer with an Anthropic API account may want an agent to both read web pages and take actions on them in a browser that the developer's application hosts. Anthropic offers a client toolset for that job. It is called the browser use tool, and its identifier is `browser_toolset_20260801`.